`sandbox.network.allowUnixSockets` and `sandbox.network.allowAllUnixSockets` govern Unix socket access for Bash commands running in the Claude Code sandbox. `allowUnixSockets` lists the socket paths that sandboxed commands can use on macOS. `allowAllUnixSockets` is broader: it lets sandboxed commands connect to every Unix socket. Either key can go in any settings file, whether user (`~/.claude/settings.json`), project (`.claude/settings.json`), local (`.claude/settings.local.json`) or managed.